**Recipe: watch a pull request until it merges (Claude Tag)**

This Claude Tag routine subscribes Claude to a single pull request, and Claude posts in the Slack channel as it moves through CI, review, and merge. One message sets it up:

```text
@Claude subscribe to PR #482 in acme/data-pipeline. Post here when CI finishes, a review lands, or it merges, and tag me if anything failed.
```

Replace the pull request number and the repository name with your own.